**I'm pretty new to having Claude do things in a browser for me. What happens if it's halfway through a task and the website suddenly wants one of those security codes it emails you?**

Claude can go and get the code for you. When a site asks for a two-step verification code partway through a browser task, Claude can find that code in a connected app, such as your email. It then fills the code in once you give your OK, so the entry waits on your approval. Anthropic described this in its Claude changelog on December 18, 2026, when the feature became generally available on Team plans; Pro, Max, and Ultra plans already had it.